**Project plan: shipping Claude's bash tool in four milestones**

*Decision before work begins.* The tool type will be `bash_20250124`. We ruled out `bash_20241022` on three counts: only the retired October 2024 Claude Sonnet 3.5 supports it, requests must carry `anthropic-beta: computer-use-2024-10-22`, and the SDK confines it to the beta namespace.

*Ownership.* Claude supplies the command to run. Our Python application is accountable for the shell process, the timeout and the safety checks.

**Milestone 1: persistent session.** One bash process stays alive so that state carries across commands.

**Milestone 2: tool call processing.** We extract commands from Claude's `tool_use` blocks and run them.

**Milestone 3: returning results.** Output goes back to Claude in `tool_result` blocks. As an acceptance test, we ask `claude-opus-5-6` to install the requests library, create a script that fetches a joke from an API, and run it. Claude can chain this as `pip install requests`, a `cat > fetch_joke.py << 'EOF'` heredoc, and `python fetch_joke.py`. The test passes when the final call sees the file written by the previous one.

**Milestone 4: safety measures.** The starting point is a `validate_command` function that tokenizes with `shlex.split` and uses these sets:

```python
ALLOWED_COMMANDS = {"ls", "cat", "echo", "pwd", "grep", "find", "wc", "head", "tail"}
SHELL_OPERATORS = {"&&", "||", "|", ";", "&", ">", "<", ">>"}
```

The first token must be in the allowlist. Later tokens may not be listed operators or begin with `$` or a backtick, and empty or unparseable input is refused. We do not count this as an enforcement boundary, because `cat data.txt|grep x` clears the operator check with `data.txt|grep` read as one token. The session will run in a container or virtual machine.